**I'm building tooling that archives Claude environments on the direct API, AWS and Google Cloud. Can one auth setup cover all three?**

Each platform authenticates its own way in the documented requests to the beta Archive Environment endpoint, so plan for three. On api.anthropic.com, you send your Anthropic API key as `Authorization: Bearer $ANTHROPIC_API_KEY`. On Claude Platform on AWS, the request is signed with AWS SigV4 and the workspace ID goes in the `anthropic-workspace-id` header. On Google Cloud (Anthropic managed), the Bearer value is the output of `gcloud auth application-default print-access-token`, and the project and workspace ID sit in the URL path instead of a header. What you can share across all three is the POST method, the `/v1/environments/{environment_id}/archive` path ending, and the headers `anthropic-version: 2026-10-21` and `anthropic-beta: managed-agents-2026-04-01`.